**I'm new to this. Do I have to open Claude to check that my connector's file upload works?**

Start without it. For the experimental MCP files extension (`io.modelcontextprotocol/files`), test your MCP server on its own with curl first, and then test in Claude Code. An upload's first call is a `tools/call` request sent to your own address with your own token and these headers:

```
Authorization: Bearer TOKEN
Content-Type: application/json
Accept: application/json, text/event-stream
MCP-Protocol-Version: 2026-07-28
Mcp-Method: tools/call
Mcp-Name: save_to_folder
```

Replace `save_to_folder` with your tool's name, which goes in both the `Mcp-Name` header and `name` in the body's `params`. A working server responds with an upload request, the response that tells Claude where to send the file.